**I'm on a Team plan and keep running through my limits in Claude Code. Is there anything that tells me what I should actually change?**

Run `/usage` at the Claude Code prompt. On Pro, Max, Ultra, Team and Enterprise plans, the breakdown it shows recommends a change for behaviors that account for 10% or more of your recent usage.

The behaviors it covers include long context, where Claude reads your full conversation on every request, and cache misses, where a break longer than the prompt cache lifetime makes the next request reprocess your full context.